`/corporate-legal:matter-workspace none` detaches the user from any active matter in the corporate-legal plugin of Anthropic's claude-for-legal repository. A matter is a workspace that keeps one client's or engagement's context separate from the rest. This subcommand makes a single edit: in the practice-level CLAUDE.md, the plugin's practice profile, it sets the `Active matter:` line to `none — practice-level context only`. The skill also requires that the change be confirmed with the user.